**Running Claude Code's ultrareview in CI, where no one can answer a trust prompt**

A script or CI job may be unable to answer the question of whether a folder is trusted, which makes `claude ultrareview` fail with `Error: Workspace not trusted`. To grant trust for a single run, add `--trust-workspace` (v2.1.309 or later). The risk is that programs named in the folder's git configuration and project settings can then be run by git and Claude Code, so reserve the flag for trusted code. An untrusted pull request should be reviewed from a branch you trust.